Anthropic's guide "Zero Trust for AI agents" warns that attackers who cannot manipulate inputs directly will target agent configurations instead. Configuration files control agent behavior, and an attacker who gains file system access can modify them to disable security controls, grant excessive permissions, or alter agent instructions. The guide describes two answers: integrity protections, which keep configurations trustworthy, and recovery capabilities, which restore known-good states when attacks succeed.